**Q: I thought we were stuck with whatever seat levels Anthropic defines in Claude for Government. My team needs a group with different models and its own spending ceiling. Any way to do that?**

You aren't limited to the Anthropic-managed ones. The **Tiers** page of the Claude for Government organization admin portal lets an owner review the Anthropic-managed seat tiers and also create their own tiers with custom model access and spend limits.

A seat tier is the setting that decides which models a member can use and how much. For your case, create a tier on the Tiers page with the model access and spend limit you want, then change the seat tier of the relevant people on the Users page.